Which value should identify a role in a spreadsheet that will be used for years? Amara, an IT operations lead, is tempted to record the readable name that Terraform shows for each role in her Anthropic organization. In the `anthropic_rbac_role` data source of the Anthropic Terraform provider (public beta), that name is `display_name`, the name of the RBAC (role-based access control) Role. For a built-in role, it is Anthropic's name for the access that the role grants, and Anthropic may change it. A spreadsheet keyed on the name could then stop matching, so a lasting reference should store the role's `id`. Amara exports both values, using `id` as the key and `display_name` only as a label.

```hcl
variable "role_id" {
  type = string
}

data "anthropic_rbac_role" "tracked" {
  rbac_role_id = var.role_id
}

output "role_key" {
  value = data.anthropic_rbac_role.tracked.id
}

output "role_label" {
  value = data.anthropic_rbac_role.tracked.display_name
}
```